Before retiring an old Google Cloud project, Elif, an organization Owner at a travel agency, needs to see which links Claude has to it, which account each one uses, and how to delete the stale one.

The **Cloud roles** table shows all of that. It is on Claude Tag's **Federated agent access** page in the admin settings, and its columns are **Role**, **Access bundle**, **Allowed hosts**, **Added**, and **Actions**.

Each Google Cloud connection's name appears under **Role**, with the workload identity provider and a **Google Cloud** chip beneath it. When the connection acts as a service account, the service account is named there too. Elif matches the provider's project number to the project she is retiring, notes which bundle holds the connection, and clicks **Remove** under **Actions** in that row.